**Questions and answers: Okta service apps and the Claude API**

*Can a machine identity in Okta call the Claude API?*
Yes, through Workload Identity Federation (WIF). Okta issues OIDC access tokens to a service application using the OAuth 2.0 `client_credentials` grant. The workload authenticates to Okta, gets back a signed JSON Web Token (JWT), and presents that JWT to Anthropic in exchange for a short-lived access token.

*Does the workload have to keep a shared secret?*
Not in the typical setup. Set the service app's client authentication to **Public key / Private key** (`private_key_jwt`) and register the workload's public key as a JSON Web Key (JWK). A client secret is the alternative, provided the environment is able to store one securely.

*What about DPoP?*
Demonstrating Proof of Possession (DPoP) is a requirement that can be set on the Okta application. Anthropic's example setup might need it disabled. That does not settle the production configuration, which still has to satisfy your organization's security requirements.

*Which identity does the Okta token carry?*
When a service app uses `client_credentials`, Okta writes the application's Client ID into the `sub` claim. The `iss` claim holds the issuer URL of the authorization server.

*Where is the Anthropic side set up?*
Open the Workload identity page of the Claude Console at `platform.claude.com/keys/workload-identity`, click **Connect workload**, and choose **Custom OIDC**. The wizard covers three resources: it registers the issuer, creates a service account, and creates a federation rule.

*Is the wizard the only route?*
No. The values that you would type into the wizard can be sent to the Admin API instead.